**Interleaved thinking on Microsoft Foundry: two hosting options compared**

Interleaved thinking is the Claude Platform feature in which Claude reasons between tool calls, so that it can consider a tool's result before making the next call or answering. Microsoft Foundry offers Claude in two hosting arrangements, hosted on Anthropic and hosted on Azure, and the two support the feature on different sets of models.

With Microsoft Foundry (hosted on Azure), interleaved thinking is available through the Messages API on seven models: Claude Opus 5.5, Claude Opus 5, Claude Opus 4.8, Claude Sonnet 5.6, Claude Sonnet 5.5, Claude Sonnet 5 and Claude Haiku 5.5.

The list for Microsoft Foundry (hosted on Anthropic) is longer. It contains those seven and adds ten more: Claude Fable 5.2, Claude Fable 5.1, Claude Fable 5, Claude Mythos 5.2, Claude Mythos 5.1, Claude Mythos 5, Claude Opus 5.6, Claude Opus 4.7, Claude Opus 4.6 and Claude Sonnet 4.6. None of these ten is listed for interleaved thinking under Azure hosting.

The beta tier differs too. Anthropic hosting has the interleaved thinking beta for both Claude Opus 4.5 and Claude Haiku 4.5. Azure hosting lists the beta for Claude Haiku 4.5 alone, and Claude Opus 4.5 is absent.

One property is shared. For both Foundry hosting options, the Messages API is the only API listed for interleaved thinking, and neither has a Managed Agents entry for the feature.